**Q: We're on a HIPAA-ready Claude Enterprise plan and applied the HIPAA configuration to Claude Code and Cowork. If an Owner enables Claude in Chrome, does our BAA extend to it?**

No. With the HIPAA configuration applied to Claude Code (local mode) and Claude Cowork (local mode), Claude in Chrome starts switched off, and an Owner can enable it under Organization settings > Claude in Chrome. Doing so makes the feature usable, but Anthropic's Business Associate Agreement (BAA) still does not cover it. Availability and coverage are separate questions here: the Owner's setting decides only the first one.